**I always thought of Mapbox as just a place to get map images. Is that how it describes itself on its Claude listing?**

No, its self-description there is broader. On the listing for the Mapbox connector in the Claude marketplace, Mapbox presents itself as a provider of location infrastructure for AI. The stated purpose is to let people build agents and apps that understand the physical world. Mapbox names four things that support this: live maps, place search, routing and current location data. Maps are therefore one item in that list, alongside searching for places and working out routes, and the connector is what connects Claude to this infrastructure.